Not all administration of a Claude Console organization needs a stored secret. A credential exists that lasts only a short time and acts on behalf of a person or a service account. It is meant for two kinds of caller: automated jobs whose platform provides an identity provider, and people typing commands at a terminal. That credential is a token with the `org:admin` scope. One limit to plan around is that a token holding this scope alone has no access to the APIs that call Claude.